# Case study: a Mac laptop, a Linux build host and Amazon Bedrock

A developer on a Mac uses Claude Desktop in a third-party (3P) deployment that reaches Claude through Bedrock with a named AWS profile called `build`. After v7.37095.0 (2026-11-24), she tried to open a Code session on a Linux build host.

The release had added this path: Code sessions over SSH to Linux and macOS hosts for Bedrock with a named profile. The administrator used `sshHostAllowlist`, which limits the hosts people can open, and allowed the build host. Claude Code signs in with the host's own profile of that name, so it used the `build` profile on the Linux machine. Her Mac's AWS credentials were not sent.

Her first attempt still failed. The administrator installed Claude Code and the SSH helper on hosts himself, and the build host had older versions. v7.37095.0 bundled Claude Code 2.1.331 and required that version on SSH hosts, along with helper version `edb2ad3a106edb03d3c0ac4bde42f95ac690d975`. Both were meant to be added, on hosts or on an organization's own mirror, before computers updated. Without them, updated computers might not start or reach SSH sessions.

Once the versions were in place, the session started and a plugin's hook ran on the Linux host under her SSH account. That was also new. For SSH sessions from Mac and Linux computers on Bedrock, Vertex AI, Foundry or a gateway, most plugins' hooks began running on Mac and Linux hosts as the SSH user, though they aren't guaranteed to run. Deployments with the Enterprise Admin Console, or with a Claude apps gateway that serves `code:` settings, were outside that change.